To confirm that relevance feedback on a search result was recorded, the HTTP status is enough: any 2xx means it was. The response body varies by backend, being empty with a `200` on real Glean and `{"status": "ok", "recorded": N}` on compatible backends. The enterprise-search skill in Anthropic's claude-tag-plugins repository checks just the code in its curl example, which sends this body:

```json
{"event": "UPVOTE", "trackingTokens": ["token-from-search-result"]}
```

with these curl options:

```
-w '%{http_code}\n' -o /dev/null
```

The request is a POST to Glean's `/rest/api/v1/feedback` endpoint.